After asking an AI helper to restructure a long function, a backend developer got back code with syntax errors, and he wants to know whether any toolmaker tracks that kind of failure. JetBrains does. It benchmarks user-driven refactoring, meaning code improvements that the developer requests, and it scores success as the ratio of syntactically correct code generated. According to JetBrains' internal benchmarks, published in Anthropic's customer case study, Claude in Amazon Bedrock delivered a 59% increase in user-driven refactoring success compared with a popular frontier LLM. The case study reads the result as showing that Claude handles developer-requested improvements more reliably. The developer should keep the definition in mind: the 59% concerns whether the generated code is syntactically correct, and the comparison is JetBrains' own.